Copying a sister team's renewal calendar looked like a shortcut for a developer at a container port. The calendar says to renew one certificate every 90 days and another every 5 years. Her own deployment, which lets Claude query berth assignments, uses certificates that the port issues itself.

Those two figures don't carry over automatically. On a Claude Enterprise MCP tunnel, the 90-day server certificate (which identifies the proxy to Anthropic) and the 5-year certificate authority, or CA (which signs it), describe what the tunnel stack's setup component creates. The sister team let that component make its certificates. A team that supplies its own has different upkeep and needs no setup token.

The consequence of a missed date is the same for both teams: requests fail when the server certificate, the CA, or the connect token expires.